**Q: There's a funding summary tool and a detailed rounds tool. Which one does S&P Global's funding-digest skill rely on, and why?**

It relies on the detailed one. Rule 3 of the funding-digest skill, in the S&P Global plugin of Anthropic's anthropics/financial-services repository, makes `get_rounds_of_funding_from_identifiers` the primary data source in preference to `get_funding_summary_from_identifiers`. The skill's reasoning is that the summary tool is faster but less reliable: it can return errors or incomplete data even when detailed rounds exist. The summary tool remains acceptable only for quick aggregate checks, namely total raised and round count. When those results seem low, they should be verified against the rounds tool.